**A PDF page is just an image to Claude, so the same rescaling math applies?**

*I figured I'd run my post-response coordinate conversion on brochure PDFs unchanged.*

It doesn't apply. Rescaling Claude's coordinates after the response starts from one required input, the pixel width and height of the image you uploaded, from which you work out the size Claude resized it to. A PDF upload gives you no such numbers. The Claude API rasterizes PDF pages to images server-side at dimensions you don't control, so the returned coordinates can't be reliably mapped back onto the page.

For coordinates on PDF content, rasterize the pages yourself, resize each image to fit the model's limits before uploading, and ask for pixel coordinates. The results then apply directly to the images you sent.